Kwame, a front-end developer, asked Claude Code to pull a page mockup from a connected app. He expected an `.html` file, but the saved name has an extra extension on the end and it doesn't open as a web page.

When Claude Code saves files through file transfers with connectors (beta), it adds `.bin` or `.txt` to some file types, `.html` among them. To open the file, Kwame renames it.

Before he fetches the rest of the design package, the save limits are worth knowing. Claude can save files of up to 500 MB each and up to 10 files at a time, so a set of 14 mockups takes more than one batch. Most files have five minutes to download. The connected app can also set a lower size limit or accept only some file types.